`BetaManagedAgentsMultiagentWorkflowsEnabled` is the Claude Managed Agents object indicating that an agent can start workflow runs. Its `predefined_agents` field is an array of `BetaManagedAgentsAgentReference` objects, one for each saved agent that a run's plan can use. Each is resolved to a specific version and has three fields, with `version` in int32 format:

```
type: "agent"
id: string
version: number
```